`files.list` and `files.get` make up the read-only IAM permissions for files on Claude Models on Google Cloud (Anthropic managed):

```
files.list  GET /v1/files
files.get   GET /v1/files/{file_id}
files.get   GET /v1/files/{file_id}/content
```

Because `files.get` spans metadata and content alike, `roles/claude.viewer` is able to download files. The two permissions appear in every predefined role: `roles/claude.viewer`, `roles/claude.user` and `roles/claude.admin`.